Playground is a part of the Claude Console, located at `platform.claude.com/playground`. It lets a developer try the Claude API in a browser first, ahead of calling `https://api.anthropic.com` from their own code. Using the API from code then requires a Claude Console account and a way to authenticate, such as a CLI sign-in or a Developer API key.